**Keeping the API key of a scheduled reviewer private**

Whoever can list a crontab can read every entry in it, so an Anthropic API key written into the cron line is exposed. When you schedule the Claude Cookbook's Python Claude Agent SDK reviewer, `scheduled_review.py`, store the key in a separate file that the job sources. Order matters: make the file while it is still empty, lock down its permissions, and then write the key into it. The file is `/srv/reviewer/reviewer.env`, prepared like this:

```
touch /srv/reviewer/reviewer.env && chmod 600 /srv/reviewer/reviewer.env
```